The `anthropic-user-profile-id` header, the `billing_policy` body field and the beta header `user-profiles-billing-2026-10-01` work together when an app's operator service account (its non-human back-end account) bills a customer through Linked billing on the Claude API. The first identifies the customer's user profile, the record that stands for that customer. The second sets the payer:

```json
"billing_policy": { "bill_to": "user_profile" }
```

The beta header is required because the body contains `billing_policy`. A request that leaves that field out doesn't need the beta header.